**One message present, one message missing**

Checking the connection of a Claude Enterprise MCP tunnel on Docker Compose means looking for two strings at once, after the stack has started:

```bash
docker compose logs tunnel-client | grep -E "relay authenticated|at capacity"
```

A working install prints lines for the first string, which signals that the connect token was accepted by Anthropic. Output that differs from the expected pattern needs troubleshooting. The string that a healthy `tunnel-client` log must not contain is `at capacity`.